**From $80 to $40: the same token volume on a cheaper model**

Consider a summarization service that uses 10M input tokens and 2M output tokens on the Claude API. At the `claude-opus-5-6` rates of $4.00 and $20.00 per 1M tokens, the bill is $40 plus $40, or $80. At $2.00 for input and $10.00 for output, those token counts cost $20 plus $20, or $40. The lower rates belong to `claude-sonnet-5-6`, the model suggested for high-volume production workloads like this one.